Two secrets sit in the configuration of a library's reading-recommendation kiosk: one labeled "key" and one labeled "token". The developer upgrading its Anthropic SDK to Claude API version `2026-10-21` wants to know whether the client can keep using both.

It cannot. The SDK now sends an API key as `Authorization: Bearer <key>`, and that is the header an authentication token uses. With one header to share, a client holds one credential.

The developer can choose a secret and pass only that one in code. The alternative is to pass nothing, in which case the client follows the credential precedence order, a fixed ranking of places to look. In the Python SDK v2 and TypeScript SDK v1 that ranking begins with `ANTHROPIC_API_KEY` and then `ANTHROPIC_AUTH_TOKEN`, so the key wins when both variables are set.